Five file actions are available to Claude without any custom tooling when it runs as a managed agent: it can glob and grep files, read them, write them and edit them, all within its sandbox. For anything done at a command line, it can also execute shell commands in the same sandbox. Claude Managed Agents, Anthropic's beta agent harness, calls the first set its file operations tools and the second its Bash tool.